**I'm going through an inherited Claude Desktop MDM profile and found `modelDiscoveryEnabled`, `orgPluginSettings` and `builtinToolPolicy`. What are they, and which version introduced them?**

All three are managed configuration keys that Claude Desktop v1.8089.0 added on 2026-05-19, under those names for plist or registry deployment. `modelDiscoveryEnabled` is a boolean for model discovery. `orgPluginSettings` was added as an object that holds organization plugin settings, and `builtinToolPolicy` is an object for the built-in tool policy.

One later change affects `orgPluginSettings`. In v1.21459.0 (2026-07-14), `orgPluginSettings[].tools.permission` began accepting the value `ask-session`. In that release the value behaved as `ask`, a prompt on every use, because the once-per-session approval flow was not yet enabled.